"What compounds have been tested against the BCL2 protein? Show me the most potent ones with their bioactivity data" is a request that starts from a therapeutic target and seeks validated compounds for it. So is "Find all approved kinase inhibitors that target EGFR with IC50 less than 100 nM", which adds an activity threshold. This style of work is target-based drug discovery, and Claude handles it through the ChEMBL connector and its access to the ChEMBL database.